`cannot_sign_out_primary_owner` is the error code that the beta Admin API request `POST /v1/organizations/users/{user_id}/sign_out` returns, with status 400, when the target is the Claude Enterprise organization's primary owner. The Members page in claude.ai offers no way around it, because no one in the organization can sign out the primary owner there either. The primary owner signs out their own sessions from their account settings in claude.ai.